Deny by default describes how self-hosted Claude Managed Agents treats Model Context Protocol (MCP) servers, which give agents tools for working in systems such as an issue tracker. The self-hosted server opens an MCP connection only when the host appears on an allowlist, and that allowlist begins with nothing in it. You fill it by writing hostnames into the `mcp.allowed_hostnames` setting of the server's settings file.